**Which role setting controls the browser extension?**

The capability is called Claude in Chrome. In a custom role on a Claude Enterprise plan, it grants access to Claude in Chrome, the browser extension that lets Claude browse web pages and act on them on the user's behalf.

Turn it on in a role to give those members the extension, or leave it off to withhold it. A member gets access when any of their custom roles grants the capability, and the setting matters only for members whose role is "Custom." People with the User, Admin, or Owner role get their permissions directly from that role. A feature disabled at the organization level can't be granted by a custom role.